A Model Context Protocol (MCP) proposal that changes messages on the wire has been accepted, and its author and sponsor each assume that the other will produce the tests. Weeks pass with nothing written.

SEP-2484 (created 2026-03-27, status Final) settles ownership: the sponsor is responsible for ensuring that a conformance scenario, the executable checks for the SEP's normative requirements, gets written. That does not mean that the sponsor must write it. In practice the SEP author is often best placed, because writing the test surfaces ambiguities in the normative language, and those are cheaper to fix before `Final` than after. Scenarios are authored in TypeScript. If this author is new to the conformance repository, the place to start is its CONTRIBUTING guide at https://github.com/modelcontextprotocol/conformance/blob/main/CONTRIBUTING.md.